**Q: Even listing local sessions in the Compliance API gives me a 404: `Local sessions are not available.` Which scope is my key missing?**

None. No key, scope, or setting on the customer side changes this response, so creating a new key won't help. The message means that the local session endpoints, which serve sessions run on users' machines, are unavailable to your parent organization.

The response doesn't depend on the session ID, and it comes from all the local session endpoints, including the list at `GET /v1/compliance/apps/sessions/local`. The condition can be temporary, so keep your queued IDs and try again on the next scheduled run. For comparison, a missing scope shows up as 403 Forbidden rather than 404.